Claude Mythos 5.2 and Claude Mythos 5.1 have identical platform coverage for preserved thinking, which determines whether a model can use thinking blocks sent back from earlier turns. It is listed for them on five platforms: the Claude API, Claude Models on Google Cloud (Anthropic managed), Claude Models on Google Cloud (Google managed), Amazon Bedrock (bedrock-runtime), and Microsoft Foundry (hosted on Anthropic). Amazon Bedrock, Claude Platform on AWS, and Microsoft Foundry (hosted on Azure) don't list it for either model.